Verifying a domain does not by itself bring employees' personal Claude accounts into a Claude Enterprise organization. Moving the personal accounts on a verified domain into the organization is the job of a distinct, optional action called domain claiming. There is no way to undo it once it is turned on. An organization can claim its domain only if it enforces single sign-on (SSO), has restricted organization creation enabled, and provisions users with Just-in-Time (JIT) or System for Cross-domain Identity Management (SCIM).